**A teammate left and we removed their Google Cloud access. The scheduled agent they set up should have stopped along with it, right?**

That assumption doesn't hold on Claude Models on Google Cloud (Anthropic managed). A Claude Managed Agents scheduled deployment (beta), which starts agent sessions on a cron schedule, continues to run there even after you revoke the Google Cloud access of the person who created it. Stopping it takes an explicit action on the deployment: pause it or archive it. With the Python SDK, use one of these:

```python
client.beta.deployments.pause(deployment.id)
```

```python
client.beta.deployments.archive(deployment.id)
```

Pause leaves you the option to resume the schedule later. Archive is final, and the deployment can't be modified once it's done.